Ten catalog records go into a librarian's bulk update, and two of them don't change. Amara, who wrote the Claude Code plugin command, needs it to report something more accurate than a plain "done" or "failed".

Anthropic's plugin-dev toolkit calls this partial success. The tool-usage guide of its mcp-integration skill recommends that a batch operation with multiple MCP (Model Context Protocol) calls track successes and failures separately. The command then reports a summary, lists the failed items with the reason, and suggests a retry or manual intervention.

```markdown
Steps:
1. Batch operation with multiple MCP calls
2. Track successes and failures separately
3. Report summary:
   - "Successfully processed 8 of 10 items"
   - "Failed items: [item1, item2] due to [reason]"
   - Suggest retry or manual intervention
```

Because the two outcomes are tracked apart, the librarian learns which two records still need attention and why.